Grace, wiring Claude to a virtual machine for software demos, has working click and capture code but is unsure what each handler should hand back. Her draft returns a large status object from every action.

Drivers for the beta computer toolset (`computer_toolset_20260801`) in the Anthropic TypeScript SDK, which subclass `BetaAbstractComputerToolset20260801`, have three kinds of return value. `screenshot` and `zoom` return a `BetaScreenshotResult`. `cursor_position` returns a `BetaComputerCursorPositionResult`. All remaining tools, such as `left_click`, `scroll` and `wait`, return either nothing or one line of text for the model.

A screenshot override can be this small, where `pngBase64()` is a method on her own backend object:

```ts
protected override async screenshot() {
  return { data: await this.backend.pngBase64() };
}
```

Grace drops the status objects: her click handlers return nothing, and a handler with something to report returns a single line.